Owner and Primary Owner are the roles that can link a cloud account in Anthropic's Verification Portal for organizations on a Claude Team or Claude Enterprise plan. The equivalent in the Claude Console is Admin. Holding the role in a single organization may not be enough: it's required in every organization that's linked to yours in the portal.